**Getting a Claude Code installation that keeps itself current**

Homebrew and WinGet installations of Claude Code wait for the user to run an upgrade command. One method avoids that step by applying updates in the background and keeping the user on the latest version. That method is the native install, and it is the recommended one. A user on Linux, macOS or WSL gets it by running this in a terminal:

```bash
curl -fsSL https://claude.ai/install.sh | bash
```